Scripting Claude Code or using the Agent SDK is possible on only one surface, the command-line interface (CLI). The same surface suits people who work in a terminal or on remote servers, and it carries the complete feature set along with support for third-party providers. Computer use, where Claude operates apps on your screen, is available there on macOS if your plan supports it. Choosing Claude Code Desktop or an IDE extension instead is a trade: you gain visual review and closer editor integration, and some features found only in the CLI are not available.